**Four mistakes that spoil a preserved-thinking migration**

Claude models with preserved thinking, including Claude Fable 5.2, Opus 5.5+ and Sonnet 5.5+, accept a `thinking` block on the Claude API only if the conversation before it is unchanged. Teams locate their harness's edits with `prefix_diff.py`, which compares the two requests where a conversation first broke and prints one attribution line per edit. Fixes are tested on a *slice*, a fixed set of conversations.

**1. Treating every edit the same way.** An accidental edit has no purpose and is deleted. A deliberate one, such as updating the date in the system prompt, has to survive in another shape: an append-only form that announces the change in a new message. Anthropic's own agent products use these same shapes.

**2. Claiming a fix that the diff never confirmed.** A change is kept when its attribution line goes to MATCH. If the pair diff looks exactly as it did before, either the diagnosis was wrong or the slice never ran the changed code. In the second case the remedy is a larger slice that covers that path, not a broader claim.

**3. Ignoring the quality eval because the line cleared.** Suppose a diff stops the harness from stripping a per-turn reminder, its line disappears, and the team's eval score shifts. That result is recorded and the diff is reverted. The exception is a change made for safety, which is recorded but falls outside the revert rule.

**4. Deciding from a single transcript.** One conversation that improves sharply doesn't justify keeping a diff, and one that degrades doesn't justify reverting it. The slice is the unit of judgment for both decisions.